**Routing Claude's tool requests to the right Python function**

When Claude has several tools, the application must turn each requested tool name into a call to the matching function. A chain of name comparisons handles this: find the branch whose name matches, pass Claude's input to the function as keyword arguments, and hand back whatever it returns. Claude Academy's Vertex AI course implements this routing for three reminder-system tools in a Python function named `run_tool`.

```python
def run_tool(tool_name, tool_input):
    if tool_name == "get_current_datetime":
        return get_current_datetime(**tool_input)
    elif tool_name == "add_duration_to_datetime":
        return add_duration_to_datetime(**tool_input)
    elif tool_name == "set_reminder":
        return set_reminder(**tool_input)
```